**More threads, more room past the cap**

With three threads active, a Claude Managed Agents session (beta) can exceed its spend cap by up to the cost of three model requests, one per thread. Model spend is not the whole excess, since tool calls in those final responses go ahead, and any web searches and running time they involve are added to the list-priced total. Anyone choosing a cap should leave space for both. The session budget is best understood as a bound on new work.